A physiotherapy clinic's manager wants to know where the cash forecast behind her payroll check comes from, and whether she gets a spreadsheet to keep. In the plan-payroll skill of Anthropic's Small Business plugin, the forecast is Step 1, and Claude produces it by invoking a separate skill, cash-flow-snapshot.

Two inputs go in: the horizon, which is the forecast window in days, and the payroll date. Four things come out: a 30/60/90-day forecast, named risk flags, a chat summary and an XLSX spreadsheet file.

The division of labor is explicit. The cash-flow-snapshot skill owns the forecast math, the confidence bands and the CSV fallback, and plan-payroll tells Claude not to rebuild any of it. The manager's payroll answer therefore comes from that dedicated forecasting skill, and the XLSX gives her the file she asked about.